**The sandbox came up, then nothing ran**

A developer launches a self-hosted sandbox for a Claude Managed Agents (beta) session and watches the worker exit before any tool call. Two questions are worth asking. Did the work item's secret, the credential Anthropic issues for the session, make it from the launcher into the sandbox? Is the worker recent enough to authenticate with that secret by itself (`ant` CLI 1.32.0, Python SDK 1.5.0, TypeScript SDK 0.125.0, Go SDK 1.72.0)? A "no" to either yields the same error. Its text refers to the environment key, but that key should stay out of the sandbox.